About 125 lines is the ceiling for the body of a skill built for Anthropic's Small Business plugin; longer material belongs in `reference/`, a folder loaded only when it is needed. Within that limit the body has a title, one or two lines on purpose, numbered headings in the form `## Step 1 — <verb phrase>`, a `## What not to do` list of mistakes with reasons, and a `## Reference files` list. The document that prescribes this `SKILL.md` layout is `skill_authoring.md`, the build-agent skill's authoring reference.